# Code review: a CI check for an MCP server

**Change under review.** The pull request adds one CI step that uses the MCP Inspector, the reference tool for testing and debugging Model Context Protocol (MCP) servers. Its description reads "verifies that the server holds up under traffic."

```bash
npx @modelcontextprotocol/inspector --cli node path/to/server/index.js --method tools/list
```

**Comment 1: the step doesn't match the description.** This command lists the server's tools and exits. It is a useful smoke test, but it says nothing about traffic. The Inspector has load testing for that purpose, covering both concurrent load (many requests at once) and sustained load (traffic that continues over time).

**Comment 2: no new tool is needed.** The CLI client, already used here, is one of three places from which the Inspector runs load tests. The other two are the web client and `mcpdo`, the experimental connection client. A developer can explore in the browser and leave the automated run to the CLI.

**Comment 3: give the pipeline something to judge by.** Inspector load testing supports thresholds and baselines for CI. Please use them in the follow-up.

**Comment 4: take the options from the right client.** The Inspector is configured through per-client flags, environment variables, and files, with catalog files kept distinct from config files. Flags such as `--catalog`, `--config` and `--method` are defined by the client, and the sets are not the same across clients. Check `mcp-inspector --cli --help` before adding any. Keep `--cli` at the front of the line too, since mode flags are recognized only there.

**Verdict.** Approve as a smoke test with a corrected description, and add load testing separately.